A marketing agency caps spending on each client's campaign agent, which runs many slow analytics queries in the background. One session finished slightly above its cap, and the account lead asks whether the limit is broken.

The limit can be working as designed. In Claude Managed Agents (beta, header `managed-agents-2026-04-01`), async tools let the agent make calls from short scripts and keep working while they run, and a session budget limits the session's cost. When a budget is set, the server checks it at two moments: before each model request and when a script makes a call.

Work that is already open can continue at the cap, so the session's list cost can pass the budget. The agency should not promise clients that the budget is an exact ceiling on such sessions. It also has to set the budget when it creates the session, because a budget can't be added later.